**Vault credential secrets: two possible locations**

A vault credential's secret in self-hosted Claude Managed Agents is stored in one of two places. If you configure a secret manager, the server puts the secret of each new vault credential there instead of in your database. The change applies only to new credentials. Any secret that the server stored earlier stays in the database, so a deployment that added a secret manager later can have secrets in both locations.